A consultant who serves two clients swaps her credentials and organization setting from one to the other but forgets to switch state files. She runs a plan and it stops with "Resource belongs to another organization".

The Anthropic Terraform provider has done this since version 0.2.0 (2026-12-15). When `organization_id` and the credentials change to another organization, `plan`, `apply` and `destroy` stop with that message and state stays as it was. Before, Terraform dropped organization-level resources such as workspaces from state and created them again in the new organization.

The check has gaps. The provider can't make it when `organization_id` is `unchecked`, for RBAC groups and their members, or for a resource that an earlier version created and nothing has updated since. For those, she can't count on the error to catch the mix-up.